**Interview question with a model answer: the two Amazon Bedrock lists**

*Question.* Per-message effort is a beta Messages API feature that lets a system message change Claude's effort level partway through a conversation. Amazon Bedrock and Amazon Bedrock (`bedrock-runtime`) list their supported models separately. How do they differ, and which model would you pick for portability?

*A strong answer.* Amazon Bedrock supports three models, fewer than any other platform: Claude Fable 5.1, Claude Mythos 5.1 and Claude Opus 5.5. Sonnet and Haiku are absent altogether.

The `bedrock-runtime` route supports twice as many: Claude Fable 5.2, Mythos 5.2, Fable 5.1, Opus 5.6, Opus 5.5 and Sonnet 5.6. It has a single Sonnet model, Claude Sonnet 5.6, and no Haiku. It also expects `mid-conversation-output-config-2026-07-01` in the `anthropic_beta` array of the request body instead of in a header.

The longer list does not contain the shorter one. Claude Mythos 5.1 is on Amazon Bedrock but not on `bedrock-runtime`, and Claude Mythos 5.2 is the reverse. The third AWS route, Claude Platform on AWS, lists neither Mythos version, so the version decides the route.

For portability, Claude Opus 5.5 is the choice, because every platform's beta list includes it. Two models come close, each with one gap. Claude Fable 5.1 is missing only on Microsoft Foundry (hosted on Azure). Claude Sonnet 5.6 is missing only from the three-model Amazon Bedrock list.

*What the interviewer listens for.* The candidate treats the two Bedrock routes as distinct, notices the Mythos split, and mentions that `bedrock-runtime` takes the beta value in the body.